To fetch, in Python, the Safety Cases that changed since the last polling run, pass the stored timestamp as `updated_at_gte`, sort with `order_by="updated_at"` and `order="asc"`, and iterate. No manual paging is needed: the loop requests more pages as it goes, and can therefore yield more cases than `limit`, which is only the page size. The call below uses the Anthropic Python SDK's `client.beta.compliance.review.cases.list` method from the Safety Cases API (beta, Compliance API), with a Claude Platform Console Admin API key.

```python
import os
import anthropic

client = anthropic.Anthropic(api_key=os.environ["ANTHROPIC_ADMIN_KEY"])

for case in client.beta.compliance.review.cases.list(
    updated_at_gte="2026-11-23T18:15:34Z",
    order_by="updated_at",
    order="asc",
    limit=100,  # per page, not in total
):
    print(case.id, case.updated_at)
```